A fishing-charter marketplace is writing its rollout plan. Step four reads: "Submit the connector in the Claude Console so that new anglers can register from Claude." The developer reviewing the plan remembers that the company's Console organization already runs with zero data retention, and she rewrites the step.

The feature they want is sign-up from your connector. With it, people who add the connector see a dialog box in Claude that offers **Continue with Claude**, once Anthropic has turned it on for the listing. Zero data retention rules out submitting connectors in the Console, as do similar data settings such as HIPAA readiness or a customer-managed encryption key. The corrected step says: "Contact Anthropic support about the connector."

She also adds a note that Signing in with Claude is in beta, may change its endpoints, parameters and behavior, and might not be suitable for production use.